An operations developer runs an invoice routing workflow on Claude Fable 5.2 through a third-party agent framework. Staff complain about long gaps with no status, and the framework gives him no way to insert messages while the agent is running. He can edit only the system prompt.

One sentence there is the fallback:

```text
Every few tool calls, give the user a one-line update on where things stand.
```

It is meant for two cases: the harness (the code running the agent loop) can't add a progress reminder, or the platform has no mid-conversation system messages to carry one. In Anthropic's testing on workflow automation tasks, the sentence cut most long silent stretches from Claude Fable 5.2. He should apply it to new conversations only, since resuming a stored conversation after changing `system` can produce a 400 error.